A boat builder's developer wants to search inside design documents that staff upload to claude.ai, yet his service receives only descriptive details and labels for each one.

That is the default content of a file frame, the payload of file checks in Inference hooks. File checks are a beta part of this Claude Enterprise feature, need **Check files** on, and cover only some claude.ai uploads. The frame gives the AI security server the file's metadata and sensitivity labels. To receive the whole file, he needs an Owner to turn on **Send file content**.

He should not expect to fetch anything afterward. The check keeps no copy of the file or its frame once the verdict is in, an upload it refuses is not stored, and the check's own records contain no file name, label or content.